**I don't want users hitting 400s when thinking goes stale after compaction, but I do want to know it happened. Possible?**

Yes. In production, set `thinking.block_binding.prefix_mismatch_behavior` to `"drop_block"`, with the `thinking-binding-controls-2026-08-01` beta header next to `compact-2026-09-04`. Requests to a Claude model with preserved thinking, such as Claude Fable 5.1, then succeed even when a condition for kept thinking is broken, for example when `system` changed.

Each discarded block shows up in the response's `input_transformations` with `reason: "prefix_binding_mismatch"`. Check the `path` of every entry. If it points into a kept turn, meaning one that follows the compaction block, a condition failed for that turn's thinking. Those entries are what you can alert on, since the request itself returns no error.